# Design note: repetitive work in software that has no connector

**Situation.** A small office enters figures into an internal ordering system installed on a desktop computer. No connector (a link between Claude and a tool such as email or a CRM) exists for it, and it is not a website.

**How Claude reaches the program.** In the Claude desktop app, Claude usually starts with a connector and then tries the built-in browser, a browser panel inside the app. When neither fits, it turns to computer use, which is in beta. That ordering exists because clicking through an interface one step at a time is the slowest of the three routes. Computer use is suited to installed software without a connector and to work that moves between apps, such as "Copy the figures from this spreadsheet into our internal ordering system."

**What computer use involves.** Claude works through the screen, mouse, and keyboard. The feature must first be turned on in Settings. From then on Claude uses it by its own choice when a task needs it, or on direct request, and during that time Claude is the one moving the cursor and typing.

**Capturing the office's method.** A skill is a set of saved instructions that lets Claude repeat a workflow the way a particular person does it. Since some workflows are easier to show than to write down, the desktop app can record one. The person starts the recording from the plus menu in the message box, performs the task once while narrating it, chooses Done, and then reviews and saves the skill that Claude proposes. The skill is then available in Claude.

**Caution.** During a recording, the person should not type passwords or secrets, and should not show sensitive information or private conversations.